A game studio's scripting assistant, maintained by Ren, should use Claude Opus 4.6 for one difficult stretch of a conversation and then drop that choice, all without restarting the session.

The TypeScript Agent SDK handles this with `applyFlagSettings()`, a method on the `Query` object that `query()` returns. One call overrides the model, and a later call with `null` clears the override.

```typescript
import { query } from "@anthropic-ai/claude-agent-sdk";

const q = query({ prompt: messageStream });

// Override the model for the rest of the session
await q.applyFlagSettings({ model: "claude-opus-4-6" });

// Later: clear the override
await q.applyFlagSettings({ model: null });
```

After the second call the session uses Claude Code's default model, even if a settings file sets `model`. If Ren wants a particular model afterwards, he should pass its name instead of `null`. The method is only available in streaming input mode, and the Python SDK has no equivalent.